Tomás, a freelance translator in Brisbane, wants to tell Anthropic about content that bothered him. A friend says that clicking "thumbs down" on Claude's response is how reporting works, but Tomás would like to know whether any other route exists before he picks one.

Other routes do exist. The "thumbs down" button on a response is the reporting tool inside Claude, and Anthropic provides additional reporting options alongside it. To find them, Tomás opens the Claude Help Center article "Report a Concern: Australian DIS Standard compliance" (DIS Standard means Digital Industry Standard). Under the heading "How to report content to us", a link leads to the additional reporting options. He can use the button in Claude or follow that link.